**Q: The `/test-file` example for Claude Code just runs the tests and reports pass or fail, right?**

It asks for more than that. The `/test-file` example in the plugin-dev plugin's command-development skill (anthropics/claude-plugins-official) runs the tests for the file given as its first argument, `$1`, and then tells Claude to analyze four things. The body reads:

```markdown
Run tests for $1:

Test execution: !`npm test $1`

Analyze results:
- Tests passed/failed
- Code coverage
- Performance issues
- Flaky tests

If failures found, suggest fixes based on error messages.
```

So beyond pass and fail results, Claude is directed to look at coverage, performance and flakiness, and to propose fixes when there are failures. The sample invocation is `/test-file src/utils/helpers.test.ts`.